The SuperLawyer MCP server, built by Law&Company and listed in the Claude marketplace, includes a way to browse cases. A user can have it list the cases in their workspace and then pick the one to ask about. This case listing sits beside the server's other functions, which are answering Korean law questions and analyzing case documents.